For the morning report to show a stoppage in dollars instead of minutes, it needs an hourly cost of downtime. Computing that cost from labor and burden would come out too low, because lost contribution and the missed commitment are left out, and people in a production meeting will stand behind only their own number. Claude therefore puts the question to the plant directly, and a plant without a number gets a placeholder plus an entry on the gaps list. The rule belongs to the commercial rates group of the `onboarding` skill in the Claude for Manufacturing plugin.